Setting a request header on an Anthropic OpenTelemetry destination always counts as a change, even if the value sent matches the previous one. An update that alters the workspace list counts too. Two events do not count: new delivery results recorded in `delivery_health`, and the addition or removal of one single workspace on the list. These rules decide the timestamp of the latest configuration or state change, which the Anthropic Terraform provider exposes as the read-only `updated_at` attribute of `anthropic_telemetry_destination`.